Every request Anthropic makes to renew an expired MCP access token in Claude Managed Agents (beta) goes to a single URL stored on the vault credential. That URL can't be edited after creation, so it has to be right from the start: use the token endpoint belonging to the same OAuth flow that produced the refresh token. On an `mcp_oauth` credential, the setting is `refresh.token_endpoint`.